**Our build pipeline needs to call the Claude API through `ant`. A teammate suggested running `ant auth login` once on the runner so we have no key to rotate. Good idea?**

Use Workload Identity Federation for the runner instead. `ant auth login` is the interactive sign-in of Anthropic's `ant` CLI: it opens a browser, exchanges the sign-in for a short-lived token and stores an OAuth profile, meaning saved settings plus tokens. Your teammate is right that this leaves no static key to manage, but the flow is meant for development on your own machine. CI jobs, servers and containers are non-interactive workloads, and Workload Identity Federation is the method intended for them. Developers on the team can still use `ant auth login` on their own laptops.